**Q: How do I tell a Claude Managed Agents agent what "good" means for my task and have it keep working until it gets there?**

Use outcomes, a Claude Managed Agents feature that Anthropic introduced at Code w/ Claude SF 2026. You define a rubric describing what a good output looks like. A separate grader then evaluates each result against that rubric, working in its own context window rather than the agent's. When a result falls short, the grader sends the agent back to revise, and this continues until the output meets the bar. Your part is writing the rubric, while the grader handles the evaluation.